**Q: Fees charged show up in the activity part of the report from Anthropic's client-report skill, correct?**

Correct. Fees charged are one of five items in the activity summary of the client-report skill, which belongs to the meeting-prep-agent plugin in the anthropics/financial-services repository on GitHub. The activity summary is the sixth step of the skill's workflow. Besides fees, it covers trades executed during the period, contributions and withdrawals, dividends and interest received, and rebalancing activity. In the finished report, this material takes one page, placed between the market commentary and the planning notes.